**How many Contact Center operations cover users, teams, variables, skills and SMS**

Twenty-two operations deal with users, 14 with teams, 13 with variables, 11 with skills and just 1 with SMS. These counts belong to the Users, Teams, Variables, Skills and SMS tags of the Zoom Contact Center API, whose requests go to `https://api.zoom.us/v2`. They come from an endpoint inventory built from Zoom's official API Hub OpenAPI document. That inventory is part of the partner-built Zoom plugin (`partner-built/zoom-plugin`) for Claude, kept in the knowledge-work-plugins repository that Anthropic hosts on GitHub.